**Shared items after a member departs**

*My understanding is that everything a person shared is gone once they're out of the organization, so there's nothing to audit in the Claude Compliance API. Correct?*

Shares can be kept after a departure, and the feed has an activity for it. `org_user_shares_retained` in `GET /v1/compliance/activities` is recorded when a member left or was removed from the organization while projects, skills, plugins or chats they had shared were still shared, and those shares were kept. It covers both voluntary departures and removals. The `user_id` field holds the tagged ID of the departed member, which lets you tie the retained shares to a specific person.